What should a florist see after connecting their Claude organization to an order-reply assistant? The designer has drafted "You're now paying through Claude" for the confirmation banner.

That wording promises too much. In Linked billing (Claude Platform OAuth, beta), the code exchange, where your back end trades the approval code for a connection ID and OAuth tokens, establishes a connection. It doesn't establish that Anthropic can charge the florist. An organization can link before it can be billed, for example when it has no billing set up yet.

So the banner should say that the customer is linked, as in "Your Claude organization is linked", and avoid saying that billing is active. If the organization can't be billed, requests charged to it can be refused with `user_profile_not_billable`, and the Claude API never bills you in the customer's place.